# Comparing the Trade-offs of Seven Access Paths

The custom-connector skill in Anthropic's Claude for Manufacturing plugin rates each way of connecting to a plant system on freshness, build cost, maintenance and its main catch. In the table, MCP refers to a Model Context Protocol server that exposes a system to Claude, a DBA is a database administrator, RPA is screen-level automation, and "you" is the party building the connection.

| Tier | Path | Freshness | Build cost | Maintained by |
|---|---|---|---|---|
| 1 | Vendor-native or hosted MCP | Real-time | None, setup only | The vendor |
| 2 | Community or third-party MCP | Real-time | Low | Nobody, unless you fork it |
| 3 | Documented API, scoped custom MCP wrapper | Real-time | Medium | You |
| 4 | Read-only database view or replica | Near-real-time | Medium | You and the customer's DBA |
| 5 | Zapier/iPaaS bridge | Minutes (polled) | Low | Zapier and you |
| 6 | RPA | Varies | High | You, constantly |
| 7 | Scheduled export contract | Export cadence | Low | Customer's IT |

Each path has a catch. A vendor MCP hands over the vendor's scope exactly, limits included. A community MCP needs only evaluating and wiring, but it becomes yours the moment it breaks. An API wrapper faces rate limits, vendor deprecation and the chance that API access is a paid license tier.

Two tiers fail without warning. Schema changes silently break a Tier 4 database view, which may also void vendor support, and a Tier 7 export, besides not being real-time, can silently stop running.

A Zapier bridge is confined to the triggers and actions that are exposed, charges per task and adds another vendor to the data path. RPA is fragile and often prohibited by vendor terms.